**Q: My understanding is that the Arfiti plugin's billing skill works one legal entity at a time and can tell me why a contract wasn't billed. Have I got that right?**

You have. The skill is arfiti-billing, and the Arfiti plugin's Claude marketplace listing describes it as running billing for one legal entity in Arfiti through the MCP tools, which Claude reaches over the Arfiti connector. It runs the governed billing operation, then reads which contracts were billed, which were skipped and which were held, along with the reason in each case. The skill also gets the usage that the billing is missing.